Bidding at a wholesale flower auction lasts two hours each dawn, and the app that writes lot descriptions with the Claude API has to keep up. The founder remembers hearing that throughput could be reserved in advance, and she adds "buy reserved tokens per minute" to the quarter's budget.

She is thinking of a Priority Tier capacity commitment: a number of input and output tokens per minute, for a specific model version and duration, whose requests are prioritized over all others. Those commitments are no longer available for purchase, and service tiers are a legacy feature. Organizations that already hold one can keep using Priority Tier through their contract end date, but the auction company has none.

The step for an organization that needs guaranteed capacity is to contact Anthropic sales at https://claude.com/contact-sales. Meanwhile, the app's requests run on the default Standard tier, with best-effort availability.